# Decision guide: which renderer will Claude Code start in?

The Claude Code CLI starts in either the classic renderer or fullscreen rendering (a research preview). Two cases are settled before anything else: attached background sessions render fullscreen, and other sessions in screen reader mode use classic. For every other session, answer these questions in order and stop at the first yes.

1. **Is `CLAUDE_CODE_DISABLE_ALTERNATE_SCREEN=1` or `CLAUDE_CODE_NO_FLICKER=0` set?** Classic.
2. **Is `CLAUDE_CODE_NO_FLICKER=1` set?** Fullscreen.
3. **Did Claude Code turn fullscreen off after a failed fullscreen start on this machine?** Classic.
4. **Are you in iTerm2's `tmux -CC` integration mode, or connected over SSH to Claude Code running on Windows?** Classic.
5. **Have you saved a `tui` setting?** The renderer it names.
6. **Does the session not fetch feature flags from Anthropic, and has Claude Code stopped offering the startup dialog that proposes fullscreen on this machine?** Classic.
7. **Does the session not fetch feature flags, and did this machine's first Claude Code launch run v2.1.239 or later?** Fullscreen.
8. **Does the session fetch feature flags, and did you first use Claude Code on or after May 6, 2026?** Fullscreen.
9. **None of the above?** Classic.

Sessions that don't fetch feature flags include those through Amazon Bedrock, Google Cloud's Agent Platform, or Microsoft Foundry, and those with telemetry turned off.

The order has practical consequences. Environment variables outrank a saved `tui` setting. A failed start (3) and the `tmux -CC` or SSH-to-Windows rule (4) also outrank the setting, yet both yield to `CLAUDE_CODE_NO_FLICKER=1`.